**Errors from `$.theme.set` when a message style is rejected**

`$.theme.set` is the call a Claude Code mod uses to apply a message `style` in the Claude Desktop app's Code tab, and it throws when it rejects the style. Catch the error and log it to the transcript in JavaScript:

```javascript
try {
  await $.theme.set({ style })
} catch (error) {
  $.ui.log(error.message)
}
```

An error containing `theme.set does not know the attribute "style"` calls for updating Claude Code in the app that displays it; `style` needs v2.1.329 or later. An error naming a property, like `style.Text.fontSize is a number of points, 11 to 28`, calls for changing that property's value.